"Here is what we did" and "here is what you should do" are different claims, and Anthropic's DevRel team makes only the first about the Claude Code setups, skills and demos it shares. The team says that none of the material counts as best-practice canon. This caution appears among the read-first notices in the README of the anthropics/claude-code-playground repository on GitHub.